Structured outputs is the stable Claude Platform feature under which a response follows a JSON schema that the developer sends with the request. It supports four Sonnet models: `claude-sonnet-5-6`, `claude-sonnet-5-5`, `claude-sonnet-5` and `claude-sonnet-4-6`. It also supports two Haiku models: `claude-haiku-5-5` and `claude-haiku-4-5-20251001`. Any of these six can be chosen for a task such as extracting invoice fields from text.